To let Claude view and edit text files, a Messages API request needs one entry in its `tools` array. The entry carries a `type`, which identifies the tool version, and a `name`:

```json
{
  "type": "text_editor_20250728",
  "name": "str_replace_based_edit_tool"
}
```

The type shown here, `text_editor_20250728`, is one version of Anthropic's text editor tool, and the name to supply for that tool is `str_replace_based_edit_tool`.